`ANTHROPIC_API_KEY` wins over `ANTHROPIC_AUTH_TOKEN` when both environment variables are set: the `ant` CLI and the Anthropic SDKs (Python, TypeScript, C#, Go, Java, PHP, Ruby, Rust) send the API key. This matters for customer-owned storage on Google Cloud Storage in Enterprise Frontier Safeguards (EFS, beta), because its Admin API requests need an access token with the `org:admin` scope. Clear the key before running them:

```bash
unset ANTHROPIC_API_KEY
```